Testing an automated issue report for the first time, a QA analyst named Leila watches the agent finish its work, yet the list of output files is empty for a moment. She suspects the report was lost.

In the Sentry triage quickstart (`managed-agents/sentry` in `anthropics/claude-quickstarts`), a short gap is expected. The Claude Managed Agent writes `TRIAGE_REPORT.md` to `/mnt/session/outputs/`, a directory that the Files API captures automatically. The quickstart's `skill.md` notes that indexing can lag 1-3 seconds after the session goes idle. The manual-run script allows for this by retrying an empty file list a few times before giving up:

```bash
uv run python run_now.py
```

If the script still finds no files after its retries, Leila should read the transcript it streamed, which shows whether the agent wrote the file at all.